Suppose a small animation studio loses a day's output because a free component misbehaved, and the owner asks whether its authors ever promised it would work. If the component is imageio 2.37.0 or imageio-ffmpeg 0.6.0, the terms appear in the third-party notices of the GitHub repository anthropics/skills, which list both under the BSD 2-Clause License.

That license says the software is provided "AS IS." It disclaims any express or implied warranties, including the implied warranties of merchantability and fitness for a particular purpose. It also states that in no event shall the copyright holder or contributors be liable for direct, indirect, incidental, special, exemplary or consequential damages arising from use of the software. Its examples include loss of use, data or profits and business interruption, and the exclusion holds "even if advised of the possibility of such damage."